While comparing methods for a benchmarking paper, a computational biologist wants to know which programs can call inherited variants in the pipeline, and whether her department's GPU node would be of use.

The Bio-Research plugin's reference for nf-core/sarek lists four germline callers for the `--tools` parameter: `haplotypecaller` (GATK HaplotypeCaller), `freebayes` (FreeBayes), `deepvariant` (DeepVariant) and `strelka` (Strelka2 germline). Because `--tools` takes a comma-separated list, she can name several in one run:

```bash
--tools haplotypecaller,freebayes,deepvariant,strelka
```

The GPU is relevant only to DeepVariant among these, and for it the GPU is optional. If she does want DeepVariant on the GPU, the NVIDIA Docker runtime must be configured on that machine.